**Registering an organization's own bucket with the Claude API**

An organization that has a bucket in its own cloud account can register that bucket through the Claude API as External Storage. A newly registered bucket starts with the status `pending_configuration`, and verification comes later, at activation. The request that does the registering is a `POST` to `/v1/organizations/external_storage`, which appears in the beta reference under the name Create External Storage.